A veterinary clinic wants an agent that turns a vet's dictated visit notes into a short take-home care sheet, one pet at a time. While setting it up, the developer wonders whether to leave on the option that lets the agent spin up a batch of other agents, just in case.

In Claude Managed Agents (beta), that option is dynamic workflows, and a simple agent like this one should have it off. A workflow run suits work with many pieces, such as hundreds of documents. Every agent that takes part in a run uses tokens, so runs belong only on tasks that need them, and a single care sheet does not.

If the clinic's agent uses the `multiagent_20261001` type, workflows start out enabled, so the developer has to switch them off explicitly:

```json
"workflows": {"type": "disabled"}
```